**Reusing my chat app's image code for Claude computer use**

*Our chat feature sends large images to the Claude API untouched and they work. Can I hand full-size desktop screenshots back to the computer use tool the same way?*

Not if they exceed the model's image limits. Ordinary oversized images are downsized automatically by default, but screenshots and zoom images returned to the computer use and browser use toolsets are an exception. When such an image arrives in a `tool_result` (the block that carries your tool's output back to Claude) and it is over the limits, the API rejects it with a validation error.

That leaves two jobs for your application. Shrink each screenshot or zoom image to fit before returning it, then scale the coordinates Claude returns up to your screen's dimensions before acting on them.